**Preserving note provenance in FHIR resources**

After a finding is converted to FHIR, a reader may still want to see which words in the clinical note support it. That evidence can be stored in `Condition.note`, or alternatively in a provenance extension. What goes there is the field's `span`, a verbatim quotation from the note, along with its `location`. The mapping comes from the optional FHIR export of clinical-note-extract, a skill that Anthropic publishes in the anthropics/healthcare GitHub repository.